**Q: I'm new to HR analytics. What kinds of report can I ask for with `/people-report` in Anthropic's human-resources plugin, and what does each one cover?**

The people-report skill, part of Anthropic's knowledge-work-plugins repository, defines four report types:

- **Headcount** is a current snapshot of the organization, broken down by team, location, level, and tenure.
- **Attrition** is a turnover analysis. It separates voluntary from involuntary departures, looks at them by team, and shows trends.
- **Diversity** gives representation metrics by level, team, and pipeline.
- **Org Health** covers span of control, management layers, team sizes, and flight risk, meaning the risk that employees leave.

You choose one by passing the report type as the argument to `/people-report`.